When a request is blocked by the policy of the user's organization, Claude Code shows an error, and since version 2.1.325 a line of guidance sits beneath it. That line explains how to keep going and gives two options. One is to edit the message after running `/rewind`, and the other is the `/clear` command.